`phone_peering:read:admin` and `phone_peering:write:admin` are Zoom classic OAuth scopes for E164 numbers sent via the peering API. The classic OAuth scopes reference in the Zoom plugin for Claude (anthropics/knowledge-work-plugins) associates the read scope with List ported numbers, Get ported numbers details, List peering phone numbers and List carrier peering phone numbers. It associates the write scope with Add peering phone numbers, Update peering phone numbers and Remove peering phone numbers.